An integration that creates a ticket type for a Zoom event uses the OAuth scope `zoom_events:write:ticket_type`. Updating a ticket type for an event relies on `zoom_events:update:ticket_type`, deleting one relies on `zoom_events:delete:ticket_type`, and listing them relies on `zoom_events:read:list_ticket_types`. Every one of these has an `:admin` variant, such as `zoom_events:write:ticket_type:admin`. The four endpoints are part of the Zoom Events Ticket Types group in the Granular OAuth Scopes reference, which belongs to the partner-built Zoom plugin in anthropics/knowledge-work-plugins.